**`OfBetaManagedAgents...` union fields: older and latest spellings in Go**

Five of the six beta union fields renamed in the latest Claude Go SDK begin with `OfBetaManagedAgents`. Older v2 versions use the first column.

| Older v2 | Latest | Constructor in v2 |
| --- | --- | --- |
| `OfBetaManagedAgentsAgents` | `OfBetaManagedAgentsAgent` | renamed too |
| `OfBetaManagedAgentsAdvisors` | `OfBetaManagedAgentsAdvisor` | renamed too |
| `OfBetaManagedAgentsMultiagentSelfs` | `OfBetaManagedAgentsMultiagentSelf` | none |
| `OfBetaManagedAgentsAgentWithOverridess` | `OfBetaManagedAgentsAgentWithOverrides` | none |
| `OfBetaManagedAgentsModelConfigsEffortBetaManagedAgentsEffortLevel` | `OfBetaManagedAgentsModelConfigEffortBetaManagedAgentsEffortLevel` | none |

An `undefined` or `unknown field` error on any of them calls for the spelling in the other column.